**Users keep telling us that Claude's replies sometimes stop mid-sentence, and we only hear about it afterward. We already export the Anthropic SDK's OpenTelemetry spans. Can we catch this ourselves?**

Set an alert in your observability backend on spans where `anthropic.message.stop_reason` equals `max_tokens`. That value identifies truncated answers, while an answer that finished shows a stop reason such as `end_turn`.

An alert on span status won't do this job, because status `OK` on an Anthropic SDK span means only that the call returned. You don't need to export prompts or responses either, since `anthropic.message.stop_reason` is present in the default `metadata_only` content mode. The same span has `gen_ai.request.max_tokens`, so you can see which limit the request set. The spans are in beta, and attribute names can change between versions.